# How to print a two-row Claude Code status line that fits the terminal

Claude Code's status line shows the output of a script you configure. This Bash script, which needs the JSON parser `jq`, prints two rows and drops the folder name when space is short.

```bash
#!/bin/bash
input=$(cat)
MODEL=$(echo "$input" | jq -r '.model.display_name')
DIR=$(echo "$input" | jq -r '.workspace.current_dir')
PCT=$(echo "$input" | jq -r '.context_window.used_percentage // 0' | cut -d. -f1)
NAME=${DIR##*/}

max_width=$((COLUMNS - 4))
# "[", "]", two spaces, and two columns for the emoji
width=$((${#MODEL} + ${#NAME} + 6))

if [ "$width" -le "$max_width" ]; then
  echo "[$MODEL] 📁 $NAME"
else
  echo "[$MODEL]"
fi
echo "${PCT}% context"
```

1. **Print one statement per row.** Every `echo` or `print` becomes its own row, so this script produces two.
2. **Read the size from the environment.** Claude Code sets `COLUMNS` to the width and `LINES` to the height, and updates both on every run. Avoid calls like `stty size` that query the terminal directly. They can fail, since the script has no connection to the terminal.
3. **Subtract four columns.** They leave room for the spacing that Claude Code adds on each side, and a line that stays within the limit isn't cut off with `…`. At 80 columns, `max_width` comes to 76. If you set `padding` in `statusLine`, subtract twice its value as well.
4. **Count emoji as double width.** The 📁 takes two columns, which the `+ 6` includes.
5. **Add color if you want it.** ANSI escape codes work in the output, for example `\033[32m` for green, as long as the terminal supports them.